Tomasz is estimating the work for a client library that wraps the Zoom Team Chat API. One group on his list deals with "matters" and their files, and he needs to know how many calls it has before he quotes a number of days.

That group is the Legal Hold tag. According to the Team Chat reference in the partner-built Zoom plugin for Claude (repository anthropics/knowledge-work-plugins), it has six operations, and every one sits under the path `/chat/legalhold/matters`. Four act on legal hold matters themselves: listing, adding, updating and deleting them. The other two act on a matter's files: one lists them and one downloads them.

Tomasz can plan six methods that share one path prefix. The reference mirrors the official Zoom API Hub OpenAPI document for Team Chat.